**Questions and answers about AI Fluency for Scientists**

**What is it?**
AI Fluency for Scientists is a Claude Academy course, currently in beta, that gives scientists a structured program for approaching their work in an AI-fluent way.

**How long is it, and is there a badge?**
It contains 40 lessons and takes about 3 hours. There is no completion badge.

**What will I be able to do at the end?**
The course names three abilities. You will be able to get help analyzing sensitive data without sharing the data. You will be able to ask for answers you can check, with the code, assumptions and sources shown. You will also be able to hand off a whole workflow and test whether you can trust the result.

**What should I do before giving an AI my work?**
Develop a plan. The course advises working out how you will collaborate with the AI and what data you are comfortable sharing with it. Its opening section leaves you with rules for what you want to share.

**How is the material organized?**
There are six sections. The first three are "Lay the groundwork," "Give AI the context and goals it needs" and "Build good habits for working with AI." The remaining three are "Learn to work agentically," "Find the edge of Claude's evolving capabilities" and "Set benchmarks for the progress that matters to you."

**Where do I learn to measure new models?**
That topic comes last, in "Set benchmarks for the progress that matters to you."